**`sessions.create()` succeeded for my Claude Managed Agents agent, so my MCP credentials and network access must be fine. Can I launch the long job?**

Success there proves less than you think. `sessions.create()` does return a 400 when the environment's `limited` networking blocks one of the agent's MCP server hosts. A wrong credential passes unnoticed, however, and so does a blocked host that the agent reaches only from the sandbox at run time. Both surface on first use.

For jobs that rely on MCP servers, credentials or locked-down hosts, send one cheap probe turn first, such as "Confirm you can reach <service> and list 1-2 items; don't start the task". Verify the reply, then send the real kickoff. Skip the probe when the job has no external dependencies.